Two kinds of npm operation are affected once Claude Code's install scripts are permitted at the user level, the fix for npm 12 skipping them. The first is each later install and update of Claude Code, where npm now runs the scripts. The second is any project install in which `package.json` has no `allowScripts` set; npm runs Claude Code's scripts there too. Both follow from listing `@anthropic-ai/claude-code` under `allow-scripts` in the user npm config.